Having already described her company while setting up another legal plugin, Sofia, a commercial lawyer now covering corporate work, is puzzled that the corporate-legal setup still asks about her house style.

The corporate-legal plugin's cold-start-interview skill, in Anthropic's claude-for-legal GitHub repository, separates two kinds of question. According to the skill, the company profile shared among the legal plugins, `~/.claude/plugins/config/claude-for-legal/company-profile.md`, holds:

- practice setting, company name, industry and what the company sells;
- size, jurisdictions and regulators;
- risk appetite and escalation names.

These should not be re-asked if the profile exists. Plugin-specific questions, such as playbook positions, review framework, house style and supervision model, stay with each plugin. Sofia is asked about house style because it belongs to that second group and is not part of the shared profile.